Verifying an Artifact download from Anthropic's Compliance API against a checksum header is possible for some responses and not others. ZIP exports of Claude Docs and Claude Sheets always carry one, single files carry one only when stored uncompressed, and ZIP archives of a version's files never do. A client of `GET /v1/compliance/apps/code/artifacts/{artifact_id}/content` should compare the body with this base64 value if it arrives. The header is `Content-MD5`.